# The Model Context Protocol Antitrust Policy: purpose and reach

The Model Context Protocol (MCP) is an open source project, and companies that compete with one another may meet in its forums. The MCP Antitrust Policy, effective September 29, 2025, governs those settings. It applies to MCP meetings, working groups, interest groups, and any other project forum where competitors may be present.

The policy starts from the project's goal, which is to develop a universal standard for model-to-world interactions. That goal includes enabling LLMs and agents to connect with and use external data sources and tools. The policy describes this mission as pro-competitive and states its own purpose in relation to it: to avoid antitrust risks while the mission is carried out.

People who take part in the project and people who contribute to it are together called participants. Each participant will use best reasonable efforts to comply in all respects with the "Antitrust Laws". That term has two parts:

- all applicable state and federal antitrust and trade regulation laws
- the applicable antitrust or competition laws of other countries

The goal of these laws is to encourage vigorous competition.

Access to the project's technical work is also addressed. Technical participation in MCP is open to all, and there is one condition: compliance with the provisions of the project's charter and its other governance documents. An engineer from a small startup and an engineer from a large vendor therefore enter MCP technical work on the same terms.